**Q: I'm reading the Brand Voice plugin's command files. Why does `generate-guidelines` refuse to use a plain relative path for its output?**

The reason is where the agent runs. In Claude Cowork, the agent's current working directory is a plugin cache directory, not the user's project. A path resolved relative to that directory would point into the plugin cache and miss the folder the user is working in. Tribe AI's `/brand-voice:generate-guidelines` command therefore states the rule emphatically: "Do NOT use a relative path from the agent's current working directory". The file `.claude/brand-voice-guidelines.md` is to be saved inside the user's working folder, which is the folder the user selected for the session.